**`--agent` on `ant beta:sessions create`**

`--agent` is the flag form of the `agent` object when Anthropic's `ant` CLI creates a Managed Agents session, and it is the way to load that object's `system` field from a file:

```sh
--agent '{type: agent_with_overrides, id: ..., system: "@./prompt.txt"}'
```

The `...` stands for the agent's ID. As a structured flag value, the object gets its `@` string replaced by the file's contents. A stdin body behaves differently here: it can't load a file into some nullable strings inside an object, `agent.system` among them, and sends the path as text.